Picture a meeting-notes helper built on the Claude API, whose developer wants fewer invented details in its recaps. That developer can let Claude express doubt where it is unsure, base each recap on direct quotes from the transcript, and verify the claims in the recap through citations. Used together, these steps (permitting uncertainty, quote grounding and citation checks) are the Claude Platform methods for reducing hallucinations, meaning unsupported or fabricated content in Claude's responses.